**Do I need to learn a query language or build dashboards to get anything out of Enterpret in Claude?**

No. Enterpret's Claude marketplace listing puts it this way: "No dashboards or query language needed. Just ask." You put your question about customer feedback to Claude directly. The integration is built for Product, CX (customer experience) and support teams. The listing also says that every insight links back to the real customer conversations behind it. If a support lead asks Claude which complaints come up most, for example, the listing's claim means each finding should trace to the actual conversations that support it.